Researching a rival's website and its reviews requires Claude to reach the web, and how that is enabled depends on which Claude experience the user has. People with the new Claude experience will find no toggle to switch, because Claude runs searches whenever they help with the task. Everyone else needs to make sure that the feature called Web Search is turned on before asking Claude to look into competitor sites and reviews.